**What does the Zoom plugin's skill router actually return?**

It returns a JSON handoff contract with six fields. The routing-implementation reference of the `zoom-general` skill, part of the partner-built Zoom plugin in anthropics/knowledge-work-plugins, names them `primarySkill`, `chainedSkills`, `confidence`, `rationale`, `needsClarification` and `warnings`. The primary skill is the specialized skill that handles the developer's query, and the chained skills are the ones added alongside it. The reference's TypeScript example types the same shape as an interface, where `SkillId` is a union of skill names such as `'zoom-oauth'`:

```ts
export interface RouteDecision {
  primarySkill: SkillId;
  chainedSkills: SkillId[];
  confidence: number;
  rationale: string[];
  needsClarification: string[];
  warnings: string[];
}
```